The Claude Tag API is a beta API on Claude Platform whose beta header value is `experimental-claude-tag-2026-10-21`. Only Claude Enterprise organizations can use it. These conditions cover Bundle plugin management, meaning the endpoints that read, add, and remove the plugins of a Claude Tag Bundle. A Bundle gives Claude tools in the Slack channels and workspaces it is attached to.